A managed IT provider's job queue treats every 503 from Anthropic's Compliance API as a passing overload and requeues it indefinitely. A few jobs have been cycling for days against the same organizations.

The usual rule for a 503 is to retry with exponential backoff, from 1 second doubling up to 60 seconds. Four kinds are exceptions:

* A small set of 503s from the local session endpoints, which cover sessions run on users' machines. These depend on an organization's settings or encryption key rather than on load.
* A 503 whose `error.details.error_code` is `deletion_not_run` and that carries `x-should-retry: false`.
* A 503 whose code is `organization_data_location_unknown`.
* A 503 from the Security posture endpoint, which can keep recurring for one organization.

Before requeuing, the worker should check which endpoint responded, the error code and the `x-should-retry` header, and route these four kinds away from the ordinary transient-error loop.